On Amazon Bedrock, a computer-use agent running Claude Sonnet 5.5 can keep its `computer_20251124` tool entry, but the entry fails with a 400 once the model becomes Claude Sonnet 5.6 or Claude Opus 5.6. The same entry is refused for Claude Sonnet 5.5 on Google Cloud and the Claude API, and for Claude Opus 5.5 on the Claude API. The error text reads `'<model>' does not support tool types: computer_20251124.` In each of these cases the `tools` entry should become `{type: "computer_toolset_20260801"}`.